**How speed-to-lead orders its digest**

The speed-to-lead skill in Anthropic's Small Business plugin tells Claude how to order the digest, the summary of incoming inquiries given to the business owner. Hot leads, the inquiries that most need prompt action, always come first, with one instruction attached, and everything else follows. Listing inquiries in the order they arrived is treated as a mistake. The skill's gotchas file explains that the digest exists to get the owner to act, and that a hot lead buried in a chronological list gets delayed.